**I clicked "Yes, and don't ask again" in Claude Code. It asked again for the same tool. Bug?**

This can be expected behavior. That option doesn't silence a tool outright. It saves an `allow` permission rule into your local settings file, `.claude/settings.local.json`, which covers only you in that one project.

An `allow` rule stored there does not beat an `ask` rule that comes from a project settings file or from your organization's managed settings. If either of those has an `ask` rule for the tool, Claude Code continues to prompt you even though your `allow` rule was saved. Look for a matching `ask` rule in the project's `.claude/settings.json` or in the managed settings; `/status` shows which files Claude Code loaded.